Sending application-made video frames into a Zoom Video SDK for Linux session uses one call that takes the Y, U and V buffers, width, height, a `0` and the rotation. In the Zoom plugin's Linux guide (anthropics/knowledge-work-plugins), `video_sender_` is stored during `onInitialize(IZoomVideoSDKVideoSender* sender, IVideoSDKVector<VideoSourceCapability>* caps, VideoSourceCapability& suggest)`.

```cpp
video_sender_->sendVideoFrame(y, u, v, w, h, 0, rotation);

// Set before joining
session_context.externalVideoSource = new MyVideoSource();
```

`MyVideoSource`, assigned to the session context prior to the join, also overrides `onStartSend()`, `onStopSend()` and `onPropertyChange(...)`. The interface it implements is `IZoomVideoSDKVideoSource`.